An app can appear as Unlinked on the Claude Console's Linked platforms page without the organization's Admin and Billing members having received any email. That can happen when the third-party app's team ends the connection from their side. If the organization itself removes the link, those members are usually emailed. The organization's own routes are the Linked platforms page, for Admin or Billing users, and in some apps an option inside the app. All of these end linked billing, the beta arrangement in which Anthropic bills the organization for Claude usage in the app.